Adaptive thinking is the thinking mode that Claude Haiku 5.5 supports: the model itself decides how much to think, and the developer steers that decision with the effort parameter. On the Claude API, effort for Claude Haiku 5.5 defaults to `medium`. Adaptive thinking is distinct from extended thinking, which is the manual mode on earlier Claude models that is controlled through `budget_tokens`.